`output_format=SomeModel` stays valid in the `anthropic` Python SDK 1.x when the value is a type, meaning a Pydantic model or class. It works with the `parse()`, `stream()` and `tool_runner()` helpers and with the non-beta `messages.count_tokens()`, and it is the only form of `output_format` that they still take. Here `Order` is a Pydantic model:

```python
client.beta.messages.parse(..., output_format=Order)
```

Such a call needs no edit when upgrading from 0.x. A dict literal in the same position has to move to `output_config={"format": {...}}`.